**Decision guide: can I make this Slack workspace change while Claude Tag is read-only?**

Claude Tag read-only mode makes claude.ai and Slack refuse some manual changes. It is part of managing Claude Tag through the Claude Tag API, a beta feature (header `experimental-claude-tag-2026-10-21`) that only Claude Enterprise organizations have. Owner status doesn't override a refusal. The questions below cover Slack workspaces and Enterprise Grids.

**Do you want to connect a new workspace or Grid?** An organization owner can make the new connection with the mode on.

**Do you want to add one workspace from a Grid that is already connected?** Adding it by hand is refused. Using Claude in that Grid workspace for the first time is allowed, though, and that first use sets the workspace up automatically.

**Do you want to disconnect a workspace or Grid?** claude.ai refuses the disconnect while the mode is on. Switching to the API doesn't help, since disconnecting isn't available through the API whether the mode is on or off. An organization owner has to turn read-only mode off before the disconnect can be made.

**Is uninstalling Claude's Slack app an alternative?** The mode allows the uninstall, and it can disconnect a workspace. It can also delete that workspace's data, so consider that consequence before choosing it.

**Which other changes require turning the mode off?** Disconnecting is one of several refused changes that the API can't make. Two more examples are a refused setting change on the Slack defaults (Claude Tag's **Slack** page in claude.ai) and attaching a Bundle, a package of access for Claude, to a group direct message. Both also need an organization owner to switch the mode off first.